**Why configure limits if Claude already resists hidden instructions?**

*We run `claude-sonnet-5-5` in Managed Agents, and it ignored every planted command in my tests. Can I skip the lockdown work?*

Keep the lockdown. What you tested is prompt injection: instructions hidden in content that the agent reads, which can steer the agent. Claude models in Claude Managed Agents (beta), including `claude-sonnet-5-5`, are inherently resilient to it, but model behavior is not a security control.

The deployment's security settings have a different job from the model's resilience. They limit the effect when an attempt does succeed. If one planted instruction gets through, the smallest tool set, separation of untrusted input from powerful tools, and approvals for risky actions limit what it can cause. These settings reduce the risk without eliminating it.